**Q: Refetch MCP client metadata on every auth request, or cache it? How long?**

Cache it. SEP-991, a Model Context Protocol (MCP) proposal created 2025-07-07, covers Client ID Metadata Documents, the JSON files that clients host at the HTTPS URL used as their `client_id`. It says servers SHOULD cache the fetched metadata while respecting HTTP headers, and it recommends a maximum of 24 hours. In practice, your authorization server follows the HTTP cache headers that come with the document and treats 24 hours as the recommended ceiling.

Caching is a SHOULD, and the 24-hour figure is a recommendation. Because SEP-991 is Final and kept as a historical record, check the current MCP specification for any change made after finalization.